The `thinking` argument of `client.messages.stream()` in the Anthropic Python SDK configures Claude's reasoning for a streamed Messages API request. Its `type` of `"adaptive"` selects adaptive thinking, and its `display` of `"summarized"` asks for a summary of that reasoning. Many models leave the summary out by default, including Claude 4.7 and later models and Claude Mythos Preview, so on those it must be requested.

```python
import anthropic

client = anthropic.Anthropic()

with client.messages.stream(
    model="claude-opus-5-6",
    max_tokens=20000,
    thinking={"type": "adaptive", "display": "summarized"},
    messages=[
        {"role": "user", "content": "Plan a no-downtime move of a 2 TB orders table."}
    ],
) as stream:
    for event in stream:
        if event.type == "content_block_delta" and event.delta.type == "thinking_delta":
            print(event.delta.thinking, end="", flush=True)
```